A climbing gym chain already has a Python parser for events from the Activity Feed of Claude's Compliance API. Its developer now wants to add changes to security sign-offs and wonders how much of the parser must be rewritten.

Most of it carries over. An `org_security_control_attestation_updated` activity, which records a change to an attestation (the organization's recorded value for a control on the Security posture page), has the standard Activity object fields, such as `id`, `type`, `created_at`, `organization_id`, `organization_uuid` and `actor`. The type adds five string fields: `control`, `action`, `status`, `previous_status` and `review_date`. Of these, `status` is the attestation's value and `review_date` is its end date.

```python
EXTRA = ("control", "action", "status", "previous_status", "review_date")

def attestation_fields(activity):
    return {name: activity.get(name) for name in EXTRA}
```

The `.get` call matters, since `status`, `previous_status` and `review_date` can be absent.